The `wrap-up` skill in the GitHub repository anthropics/launch-your-agent begins with a step called "Read the state". In it, Claude reads what a `/launch-your-agent` build of a Claude Managed Agent left in the `./my-agent/` folder, including the overview page that already exists from the build. The items it reads are these:

```
build-sheet.json
IDS.env
NEXT-DIRECTIONS.md
outcome.md
evals/
agent-overview.html
```